Three teams at a payments processor on Claude Enterprise each need to read employees' Claude caps: the HR system is in Java, the alerting daemon is in Rust, and the staff portal is in PHP. One developer pasted the Python attribute path into all three tickets, and it matches none of those languages.

The Spend Limits API, available to Claude Enterprise organizations only, sits under the beta organization namespace in every one of these SDKs, spelled in each language's own style:

- Java: `client.beta().organization().spendLimits()`
- Rust: `client.beta().organization().spend_limits()`
- PHP: `$client->beta->organization->spendLimits`

Java and Rust both chain method calls and differ only in the last name, camel case for Java and snake case for Rust. PHP uses `->` with no parentheses. Each team needs an Enterprise Admin API key, and the SDK sends the `anthropic-version` header and fetches further pages during iteration.